Three things can win over a fully configured federation environment in the Anthropic SDK. An API key, access token or credentials passed to the constructor comes first. `ANTHROPIC_API_KEY` or `ANTHROPIC_AUTH_TOKEN` comes second, and a configuration profile named in `ANTHROPIC_PROFILE` comes third. Since the earliest source to yield a credential is the one used, the Workload Identity Federation environment variables take effect only when those three yield nothing. They hold position four of five and outrank just the active profile. This ordering is called credential precedence.